**My dev server won't start in Claude Code's sandbox on my Mac. What should I look at?**

*I'm new to this. I have the sandbox on, I asked Claude to start my local dev server, and it couldn't bind its port. Is there a setting for that?*

The setting to look at is `sandbox.network.allowLocalBinding`. Claude Code 2.1.281 (September 23, 2026) improved its sandbox guidance on macOS for exactly this case: when a local dev server can't bind a port, Claude points you to `sandbox.network.allowLocalBinding`.

The improvement was to the guidance, meaning what Claude tells you when the failure happens, and it was described for macOS. If Claude doesn't mention the setting, run `claude --version` and see whether your install is older than 2.1.281.